# Scaffold or Review: Two Entry Points in commerce-builder

The commerce-builder plugin for Claude Code, part of Anthropic's anthropics/commerce-agents repository, serves two situations. Its six skills and four commands can build a shopping agent or a merchant agent on the repository's packages, and they can also bring an agent that already exists onto those packages. Two of the commands mark these starting points.

| | `/scaffold-commerce-agent` | `/review-commerce-agent` |
|---|---|---|
| Starting point | A new agent | An agent you already run |
| How it gathers facts | Interviews you about your stack | Maps the running agent |
| Middle step | Plays the plan back | Compares the agent with the reference, row by row |
| Result | A shopping agent, a merchant agent, or both, scaffolded on the reference packages | Conversion of the rows you pick |

The review leaves the choice to the developer. After the row-by-row comparison, the rows it converts are the ones the developer selects. The scaffold's checkpoint comes earlier, when it plays the plan back before producing the agent or agents.

In one respect the two behave alike. Each records what it learned in the project's `CLAUDE.md` file, in a part headed `## Commerce agent decision record`. The remaining two commands, `/add-commerce-flow` and `/author-commerce-evals`, consult that record rather than repeating the questions. Whichever entry point a team takes, the later commands draw on the same written record.